**Can a GitHub event kick off my cloud scheduled task?**

*So I've got a Claude Code scheduled task running in the cloud, and it works nicely, but I'd love for something happening on GitHub to set it off. Can Claude wire that up from a TypeScript Agent SDK session?*

Yes, through the `RemoteTrigger` tool, which manages cloud scheduled tasks. Its `create_webhook_trigger` action attaches an event source, such as a GitHub event, to a scheduled task that already exists, so that the event fires it. The `body` field is required for this action, and it names the source, the events and the task to fire.

You need Claude Code v2.1.225 or later. `RemoteTrigger` itself is available only when the session is authenticated with a claude.ai account on a plan with cloud scheduled tasks enabled.